The `organization_id` argument of the Anthropic Terraform provider's `anthropic_beta_plugin_marketplace` data source follows different rules for different keys. A `read:org_audit` or `read:compliance_org_data` key created for all of a parent organization's linked organizations receives a 404 when the named organization is not a child of the key's parent, or when the Plugins API is not available there. Any other key may pass only its own organization's ID, and another organization returns a 404. A key with no organization of its own must always pass `organization_id`.

```hcl
data "anthropic_beta_plugin_marketplace" "example" {
  marketplace_id  = "marketplace_..."
  organization_id = "org_..."
}
```